The IT coordinator of a school district suspects that many teachers never run Zoom sessions, while a few run a great many. He wants to see which hosts are active, then look more closely at one teacher's meetings.

Two Zoom Meetings API operations fit, both listed under Reports in the Meetings reference of the Zoom plugin for Claude. `GET /report/users` gets active or inactive host reports, and its operation ID is `reportUsers`. For one person, `GET /report/users/{userId}/meetings` gets meeting reports for that user, under the operation ID `reportMeetings`.

```
GET https://api.zoom.us/v2/report/users
GET https://api.zoom.us/v2/report/users/{userId}/meetings
```

He starts with the host report and then puts the teacher's ID in place of `{userId}` in the second call. Scopes are defined per operation, so he checks each one's Zoom API Hub page first.